**Main colors in the `brand-guidelines` skill**

The `brand-guidelines` skill, shown in Anthropic's November 19, 2025 article "How to create Skills," gives Claude four main Anthropic brand colors as hex codes. Dark is `#141413`, for primary text and dark backgrounds. Light is `#faf9f5`, for light backgrounds and text on dark. Mid Gray is `#b0aea5`, for secondary elements. Light Gray is `#e8e6dc`, for subtle backgrounds.